**Who signs off before we adopt message threads?**

*I'm tuning latency on a teammate's Claude API service, and message threads look like a win. I was going to treat it as a purely technical switch and merge it. Anything I should raise first?*

Raise data retention. A message thread, set with the `thread` request field, lets calls after a conversation's first send only their new messages, and the feature comes with retention terms. Accepting those terms is a decision for the developer who owns the application, and it should be made before the thread is adopted. A good timing result doesn't settle it. Link the retention part of the Message Threads documentation beside your proposal, so your teammate weighs the terms together with the seconds saved.